**Q: I saved a session ID from a Claude Agent SDK run on one CI worker and passed it to `resume` on another. Shouldn't the ID be enough?**

The ID alone isn't enough, because session files are local to the machine that created them. The second worker doesn't have the transcript. The same applies to ephemeral containers and serverless environments.

To resume on a different host, you have two routes:

- Pass a session store: a `sessionStore` (TypeScript) or `session_store` (Python) adapter mirrors transcripts to your own backend. Resume from a `cwd` matching the original run's.
- Move the session file, `~/.claude/projects/<encoded-cwd>/<session-id>.jsonl`, to the new host before calling `resume`.

As an alternative, skip resuming and pass the results you need into the prompt of a fresh session.